# Comparing confluent-skill-creator and confluent-skill-reviewer

Five Confluent skills are named on the marketplace listing for the Streaming Skills Plugin. Three have names beginning with `confluent-cloud-`: `confluent-cloud-cdc-tableflow`, `confluent-cloud-flink-sql` and `confluent-cloud-provider-integration`. The other two, `confluent-skill-creator` and `confluent-skill-reviewer`, take skills themselves as their subject. One produces a skill and the other examines one.

| | `confluent-skill-creator` | `confluent-skill-reviewer` |
|---|---|---|
| Action | Creates a skill | Reviews a skill |
| Object | Confluent-specific skills for external users | A Confluent agent skill in its repository |
| Defined by | The technologies that the new skill relates to | The standards that the skill is checked against |

## What the creator covers

According to the listing, `confluent-skill-creator` is the skill to use when someone wants to "create, build, or author a new skill". The new skill is Confluent-specific and is meant for external users. The related technologies include Confluent Cloud, Confluent Platform, Apache Kafka and WarpStream.

## What the reviewer checks

The listing gives `confluent-skill-reviewer` four standards to review against:

1. The Agent Skills spec, at agentskills.io.
2. The Confluent conventions written in CLAUDE.md.
3. The PR template gates.
4. The evals-as-contract rule.

Its stated scope is a Confluent agent skill "in this repo", so the description ties the review to skills that live in the reviewer's repository. The creator's description names external users as the people its skills are made for.